Before someone creates an AWS KMS key for Claude's customer-managed encryption keys (CMEK) feature, they must be given a UUID that identifies the organization. Users of claude.ai find it by opening **Organization settings** and then **Organization and access**. Claude Console users find it at platform.claude.com/settings/organization. The value goes to the key creator as the bare UUID, with no `org_` in front. This value is the Anthropic organization ID.